**Troubleshooting: size limits with Claude Mythos 5.1**

**Symptom: fewer words fit in the 1M-token context window than planned.**
The estimate probably assumed about 750k words per 1M tokens. That ratio belongs to models from before the current Claude tokenizer, the component that splits text into tokens. The current tokenizer arrived with Claude Opus 4.7, and on it 1M tokens is roughly 555k words or 2.5M Unicode characters. By that measure, a 700k-word collection exceeds 1M tokens and has to be trimmed or split.

**Symptom: you need a response longer than 128K tokens.**
On the synchronous Messages API, 128K tokens is the maximum output of Claude Mythos 5.1. A higher ceiling exists in beta on the Message Batches API: the `output-300k-2026-03-24` beta header permits up to 300k output tokens. The models listed for it are Claude Opus 5.5, Claude Opus 5, Claude Sonnet 5.5, Claude Sonnet 5, Claude Haiku 5.5, Claude Opus 4.8, Claude Opus 4.7, Claude Opus 4.6 and Claude Sonnet 4.6. Claude Mythos 5.1 is absent from that list, so a design needing 300k output tokens should use a listed model in a batch.

**Symptom: moving to batches was expected to lift the limit.**
The stated batch benefit for Claude Mythos 5.1 concerns price. The Batch API takes 50% off the $10 input and $50 output rates per million tokens, giving $5 and $25.

**Symptom: the pipeline expects an image back.**
Claude Mythos 5.1 accepts images and text as input, but its output is text.